**Worked example: checking three needs against the Flexport plugin's listing**

A logistics coordinator wants to know whether the Flexport plugin in the Claude marketplace covers three needs: looking up ports, looking up addresses, and booking freight. The check compares those needs first with the listing's description and then with its tool names.

*Step 1: the description.* According to its listing, the plugin helps users do five things: search logistics reference data, track and browse shipments, review quote requests and pricing, request rates, and create freight bookings. The two lookup needs fit best under searching reference data, and the third need matches creating freight bookings.

*Step 2: ports.* The plugin has five network search tools, and `network_search_ports` is the one whose name mentions ports.

*Step 3: addresses.* Two of the five names mention addresses, `network_search_addresses` and `network_search_google_addresses`. The other two network search tools, `network_search_company_entities` and `network_search_hs_codes`, name different subjects and are outside this coordinator's three needs.

*Step 4: booking.* Of the 16 tools that the Flexport plugin lists, two are for booking. They are `rates_book_without_rate` and `rates_instant_book`.

*Result.* Each of the three needs has at least one tool with a matching name: one for ports, two for addresses and two for booking. That accounts for five of the plugin's 16 listed tools.